A seafood exporter's developer exported Claude's Slack configuration as a pile of JSON objects and now has to sort them and link each back to the right place in Slack.

The objects come from the Claude Tag API (beta, Claude Enterprise organizations only), and two fields do the job. The `type` field says which kind of object it is, and `slack` holds Slack's own IDs.

| Object | `type` | Fields under `slack` |
| --- | --- | --- |
| Channel | `slack_channel` | `workspace_id`, `channel_id` |
| Workspace | `slack_workspace` | `workspace_id` only |

Code that reads `channel_id` should check `type` first, since a workspace object has none. Otherwise the two kinds have the same fields: their IDs, their settings and the sources of those settings, and when they were set up and last changed. The IDs under `slack` are distinct from the API's own `slch_` and `slws_` IDs.